FedRAMP and DoD Impact Levels are certifications for cloud services, meaning IaaS, PaaS and SaaS (infrastructure, platform and software as a service). Anthropic explains that AI models are software components, not cloud services. Claude models therefore deploy within authorized environments, and customers maintain their compliance posture through the hosting platform.